**Q: My users get company names slightly wrong all the time, like LLC instead of Inc. Does summary-based retrieval with Claude fall apart when that happens?**

The Claude Cookbook's Summary Indexed Documents example includes exactly such a query, and it worked in that case. The Python code ranks document summaries with `claude-haiku-5-5` and extracts clauses with `claude-sonnet-5-5`. Three sublease agreements were indexed, and the query was "What contract is for the sublessor Apex Innovations, LLC?"

The printed ranking gave the correct document 8.0 and the other two 0.0:

```
Initial ranking: [('doc1', 8.0), ('doc3', 0.0), ('doc2', 0.0)]
```

At the clause extraction step, the answer pointed out that the query appeared to be in error, because the document names the sublessor as "Apex Innovations, Inc.", a Delaware corporation. That is the outcome of a single example query.